Ben is building a tool inside the Anthropic TypeScript SDK that reads a file from disk, launches another program, and later stops it. His first draft imports `fs` and `child_process` directly, and the linter rejects it.

In the anthropic-sdk-typescript repository, CLAUDE.md routes this work through two modules:

```
src/internal/secure-fs/node.ts
src/internal/secure-process/node.ts
```

File system access goes through the first, not through `fs`. eslint enforces that, and the rule in `eslint.config.mjs` lists the files that still use `fs`; a file comes off the list when it moves over. Starting and signaling processes goes through the second module, not through `child_process` or `process.kill`, and the rule for it has a list of its own. Ben should also reconsider any synchronous calls in his draft, because the guide warns that a `*Sync` call blocks the caller's event loop.